**Claude can describe an article but can't open it**

A communications manager named Oyin asks Claude in Slack about a trade publication's story on her company. Claude answers with details from search. When she asks it to fetch the page itself and quote a paragraph, it says it can't. Her admin enables web search in claude.ai admin settings, and nothing changes.

In Claude Tag channels, web search and network access are separate. Search works regardless of what a channel session may connect to, so Claude can answer from search while being unable to fetch the same page. Enabling web search in claude.ai admin settings doesn't open network access for channels.

Channel sessions deny outbound network access by default, so the admin has to allow the host. For a page that Claude's fetch tool can't reach in an Anthropic-hosted environment, that means giving the channel an environment that allows the host, then testing in a new thread.